**Q: What does the brand-voice-enforcement skill actually do, and where does it come from?**

It belongs to Brand Voice, a plugin that Tribe AI built for Claude Cowork. The plugin sits in the `partner-built` folder of the anthropics/knowledge-work-plugins repository on GitHub. The skill takes brand guidelines that a user already has and applies them to sales and marketing content. It loads the guidelines, applies voice constants (the personality traits that never change) and tone flexes (adjustments for content type and audience), validates the output, and explains the brand choices that it made.